**Viewing, changing and removing a plugin's installation settings (Anthropic TypeScript SDK, beta)**

All installation settings of an organization plugin are read by plugin ID, with GET /v1/organizations/plugins/{plugin_id}/installation_settings, giving a `BetaPluginInstallationSettingsPageCursor`. A single setting is addressed by its target at /v1/organizations/plugins/{plugin_id}/installation_settings/{target}: POST changes it and yields a `BetaPluginInstallationSetting`, while DELETE removes it and yields a `BetaDeletedPluginInstallationSetting`. The Anthropic TypeScript SDK calls these `list`, `update` and `remove` on the beta resource `client.beta.organization.plugins.installationSettings`, so the first argument depends on the method.

```ts
const settings = client.beta.organization.plugins.installationSettings;
await settings.list(pluginID, { ...params }); // plugin ID first
await settings.update(target, { ...params }); // target first
await settings.remove(target, { ...params }); // target first
```